**`update` on the thread helper: scope and limits**

`update` edits the fields of a Claude SDK message thread helper (beta header `message-threads-2026-08-12`). The call sends nothing, and the new values hold for every later turn.

```
thread.update(...)                   # default form, as in Python
thread.Update(p => p with { ... })   # C#
thread.Params.MaxTokens = ...        # Go
thread.update(b -> ...)              # Java
$thread->update([...])               # PHP
```

Two limits apply once the thread has a response. The helper refuses a turn that changes `system` or `tools`. The API rejects a change to any fixed field, meaning a field whose value is stored with the thread.